`ImageBlockParam` and `DocumentBlockParam` represent images and documents sent to the Claude API with the Anthropic Rust SDK (beta). The SDK creates this content from bytes, a URL, base64 data, or an uploaded file. In these examples, the bytes and base64 image constructors also take a media type, and the uploaded file is identified by its ID.

```rust
let chart = tokio::fs::read("chart.png").await?;
let a = ImageBlockParam::from_bytes(chart, Base64ImageSourceMediaType::Png);
let b = ImageBlockParam::from_url("https://example.com/photo.jpg");
let c = ImageBlockParam::from_base64("iVBORw0KGgo=", Base64ImageSourceMediaType::Png);
let d = DocumentBlockParam::from_file_id("file_abc123");
```